**When many developers get an approval prompt at once**

If developers across an organization start seeing Claude Code's security approval dialog, some mid-session and some at launch, a change to a widely matching Claude apps gateway policy can explain it. Open interactive sessions surface the dialog at the next hourly poll, and everyone else meets it the next time they start Claude Code interactively. The changes with this effect are a newly pushed hook and any environment variable in `env` that needs developer approval.